**How to build a reusable prompt for a recurring financial analysis in Claude**

Some financial work repeats, such as a peer comparison that you refresh every quarter. For analyses like that, set up a consistent prompt structure once and use it again each time.

1. **Fix your vocabulary.** Pick one name for each metric and keep that terminology for the whole analysis. If the first message says "EBITDA margin," later messages should say "EBITDA margin" as well.

2. **Decide on data freshness.** Tell Claude whether you need the latest available data or a specific historical period. Give this choice its own place in the structure so that you answer it on every run.

3. **State the output format.** Ask for a table, bullet points or a narrative, whichever you prefer to read.

4. **Try it small.** Begin with a smaller test request, perhaps on one or two companies, and scale up after you have seen the result.

5. **Save what worked.** Keep the successful prompt as a template for the next time the analysis comes around.

A saved template could look like this, with brackets marking the parts that you fill in:

```
Retrieve revenue and EBITDA margin for [tickers].
Data: [latest available, or a specific period such as Q1 2023 through Q4 2024].
Format: [table, bullet points, or narrative].
```

For a software peer group, the tickers might be CRM, NOW, WDAY, TEAM and ZM. The metric names and the order of the lines stay constant between runs, while the bracketed values change.